A theatre's props-inventory agent reaches Claude through Amazon Bedrock (bedrock-runtime). Stage managers want to see what it has located so far, and the developer cannot tell where the beta name goes in a bedrock-runtime call.

The feature is progress updates, short notes that Claude writes between tool calls, shown by setting `thinking.display` to `"updates"`. On Amazon Bedrock (bedrock-runtime), the beta is sent in the `anthropic_beta` array of the request body, with each request. The relevant part of the body looks like this:

```json
{
  "anthropic_beta": ["thinking-display-updates-2026-08-18"]
}
```

Progress updates are in beta there and on six other platforms: the Claude API, Amazon Bedrock, Claude Platform on AWS, Claude Models on Google Cloud (Anthropic managed), Claude Models on Google Cloud (Google managed) and Microsoft Foundry. They need one of the supported models, which include Claude Fable 5.2 and Claude Opus 5.6.